While a podcast editor listens through a segment, her transcript assistant on Claude Fable 5.1 sits unused. Its developer keeps the stored transcript warm by sending "reply OK" on a timer and throwing the answer away.

The Claude API can do the refresh with no answer at all: resend the cached prefix with `max_tokens: 0`. Anthropic measured this on October 20, 2026, three times each on Claude Fable 5.1, Claude Opus 5.5, Claude Sonnet 5.5, and Claude Haiku 5.5, using a 10,000-token system prompt in the 5-minute prompt cache. A `max_tokens: 0` request sent 4 minutes after the cache write returned no output, read the whole entry, and wrote nothing. A request 4 minutes later, 8 minutes after the write, still read the whole entry. The developer can set the timer to fire 4 minutes into a pause, as tested.